**Q: I got a response object back from Claude in my MongoDB RAG notebook, but I just want the answer as a string, plus the articles behind it. How does the cookbook do that?**

The Claude Cookbook tutorial "How to build a RAG system using Claude and MongoDB" (March 2024) joins only the text blocks of the response's content. Its Python function `handle_user_query` ends like this, where `response` is the result of `client.messages.create` with `claude-opus-5-5`:

```python
response_text = "".join(block.text for block in response.content if block.type == "text")
return response_text, search_result
```

The condition `block.type == "text"` skips any block that isn't text. The function returns two values: Claude's answer and `search_result`, the string compiled from the MongoDB vector search results. The tutorial unpacks them with `response, source_information = handle_user_query(query, collection)`.